A sales representative has two jobs for Claude this afternoon. One is updating the customer record on her screen. The other is gathering background research for a report while she takes calls. She has heard Claude can use the web in two ways and isn't sure which fits which.

Anthropic draws the line by whose browser the work needs. Claude in Chrome, a browser extension, is for the page the user already has open, with accounts already signed in: updating a CRM, working through an inbox, or editing the document in front of them. Her customer record belongs there.

Claude Cowork's built-in browser, in the Claude desktop app, is for handing web tasks to Claude while the user keeps working. Anthropic's examples are gathering research for a report and collecting the month's invoices from a vendor portal. Her research goes to the built-in browser.